**Code review: the tool-handling branch of a tool search loop (Python)**

This review covers a conversation loop modeled on the Claude Cookbook recipe "Tool search with embeddings" (November 24, 2025), which uses the Python `anthropic` SDK with `claude-sonnet-5-5`. In the code, `handle_tool_search` is the application's embedding search, which returns tool references, and `mock_tool_execution` returns mock output for any other tool.

```python
if response.stop_reason == "end_turn":
    break

if response.stop_reason == "tool_use":
    tool_results = []
    for block in response.content:
        if block.type == "tool_use":
            if block.name == "tool_search":
                content = handle_tool_search(
                    block.input["query"], block.input.get("top_k", 5)
                )
            else:
                content = mock_tool_execution(block.name, block.input)
            tool_results.append(
                {"type": "tool_result", "tool_use_id": block.id, "content": content}
            )
    if tool_results:
        messages.append({"role": "user", "content": tool_results})
else:
    print(f"\nUnexpected stop reason: {response.stop_reason}")
    break
```

**Placement of the append: approved.** The `messages.append` call sits after the `for` loop, so everything produced for one Claude turn travels back in one user message. That list may hold search references, outputs of executed tools, or both.

**Stop reasons: approved.** A value of `end_turn` finishes the conversation and `tool_use` runs tools. Anything else is printed as "Unexpected stop reason" and ends the loop, matching the recipe.

**Beta header: please confirm.** The `tool_search` branch relies on dynamic tool loading, meaning that tool definitions are returned inside tool results through Claude's tool search feature so that Claude can discover new tools mid-conversation and use them right away. The `messages.create` call above this branch has to pass `extra_headers={"anthropic-beta": "advanced-tool-use-2025-11-20"}`, the beta header that enables tool definitions in tool results.